**Listing a skill whose content is generated dynamically**

Some Agent Skills (workflow instructions anchored by a `SKILL.md`) have content that a Model Context Protocol server generates dynamically. Such a skill still needs a `resources` field in its `skills/list` entry, since omitting that field makes the entry invalid under the Skills Extension proposal SEP-2640 (2026-04-23, Final, historical record). The server writes a single string where the file array would go, and that string is `"dynamic"`. A dynamically generated `git-workflow` skill would be listed like this:

```json
{
  "uri": "skill://git-workflow/SKILL.md",
  "frontmatter": {
    "name": "git-workflow",
    "description": "Follow this team's Git conventions for branching and commits"
  },
  "resources": "dynamic"
}
```